A meetup organizer wants to lead a room of operations engineers through building their first agent. She has just one API key to share, and she would like attendees to spend their time on decisions more than on typing.

"Ship Your First Managed Agent" fits both constraints. It is a Code with Claude workshop in the `ship-your-first-managed-agent/` folder of anthropics/cwc-workshops, and it is built to run with a whole room on one API key.

Participants start from a Streamlit on-call dashboard with three pages open and an SRE Agent panel that is offline. SRE stands for site reliability engineering. Claude Code fills in the file `agent.py` one part at a time, while each participant makes the judgment calls. The repository is not maintained, so she should try the materials herself before the event.